An event arrives that puzzles the developer of a museum audio-guide script generator: it reports a staff view of a Claude API message written days before the museum enrolled. He concludes that all older content must be tracked too and starts to say so in the team wiki.

One such event proves nothing about the rest. Access Transparency, which reports human views by Anthropic personnel in the Compliance API Activity Feed, is not guaranteed to be retroactive. It covers human access to content written to the Claude API on or after the organization's enrollment date. Events for content written earlier might show up, as this one did, but Anthropic does not promise them.

The wiki entry should name the enrollment date as the start of reliable coverage and describe earlier events as possible only.